**What's actually inside a GitHub Actions identity token? I want to know which fields my Anthropic federation rule has to work with.**

Decoded, the token is a set of claims describing the workflow run. In Workload Identity Federation for the Claude API, the federation rule matches against them to decide which runs can authenticate. A push to `main` looks like this:

```json
{
  "iss": "https://token.actions.githubusercontent.com",
  "sub": "repo:your-org/your-repo:ref:refs/heads/main",
  "aud": "https://api.anthropic.com",
  "repository": "your-org/your-repo",
  "repository_owner": "your-org",
  "ref": "refs/heads/main",
  "sha": "abc123...",
  "workflow": "CI",
  "actor": "octocat",
  "event_name": "push"
}
```

The `iss` claim names GitHub's hosted issuer, and `aud` is the audience you chose when requesting the token. The `sub` claim combines the repository with the trigger context. The remaining claims are `repository`, `repository_owner`, `ref`, `sha`, `workflow`, `actor` and `event_name`.